`slack_workspace` is the Claude Tag API source type for a setting value that comes from the Slack workspace or from settings stored on its Enterprise Grid. It appears in `sources`, the field that names each setting's level, and looks like this:

```json
{"type": "slack_workspace", "slack_workspace_id": "slws_011CZkZnWa7xPc3uJfZe5LgT"}
```

The `slack_workspace_id` field is never `null`. Two other types come with no ID field at all: `slack_default`, for the organization's Slack defaults, and `default`, for the built-in default. The Claude Tag API is in beta and available to Claude Enterprise organizations only.